Priya, a mobile developer, opens Claude Code in her terminal and sees a warning about her company's settings. That afternoon her teammate reports the same warning in Claude Desktop's Code tab, and she wonders whether these are two separate problems.

Both are seeing Claude Code's "Remote managed settings failed to load" warning. It concerns server-managed settings, which an organization's administrator maintains on a server and Claude Code fetches. The warning appears when a session is eligible for those settings but Claude Code either couldn't fetch them or couldn't apply what the server returned. Claude Code shows it in interactive sessions and in Claude Desktop's Code tab, which explains why both of them see it. Priya should read the cause in parentheses, act on it, and run `/status` or `claude doctor` for the full diagnostic.